Suppose your tests should send the Anthropic Python SDK's requests to a test server at `http://my.test.server.example.com:8083`. There are two ways to redirect them. From the shell, export the address as the environment variable `ANTHROPIC_BASE_URL`. From Python, supply the address when building the client, using the `base_url` argument of the `Anthropic` constructor.

```bash
export ANTHROPIC_BASE_URL="http://my.test.server.example.com:8083"
```

```python
client = Anthropic(base_url="http://my.test.server.example.com:8083")
```